After getting a first Claude request to work on Amazon Bedrock's `bedrock-runtime` endpoint, whether through one of Anthropic's client SDKs or an AWS SDK such as Boto3 for Python, a developer may next want to check Bedrock's prices. AWS answers that question on its own website, at https://aws.amazon.com/bedrock/pricing/. That address leads to the Amazon Bedrock pricing page.